"How will people know what to put in the config file?" asks a technical writer documenting a teammate's Claude Code plugin. The plugin-settings skill in plugin-dev recommends a template in the plugin's README. Under a `## Configuration` heading, the README tells readers to "Create `.claude/my-plugin.local.md` in your project:" and then shows a file that they can copy, with YAML frontmatter for the settings and a short markdown body:

```markdown
---
enabled: true
mode: standard
max_retries: 3
---

# Plugin Configuration

Your settings are active.
```

Below the template goes a restart note, which the skill words as "After creating or editing, restart Claude Code for changes to take effect." The note is needed because settings changes require a restart of Claude Code.